**Q: I have a channel ID in Zoom Video Management. I believe updates go through PATCH rather than PUT. Can you confirm, and what else can I do with that ID?**

Confirmed: updates use PATCH. The Zoom plugin for Claude's Video Management reference (in Anthropic's knowledge-work-plugins repository) lists three methods on `/video_management/channels/{channelId}`. GET returns channel details, PATCH updates the channel and DELETE deletes it. A separate sub-path ending in `/actions` handles what the reference summarizes as "Channel actions", also with PATCH.

```
GET    /video_management/channels/{channelId}            getChannelDetail
PATCH  /video_management/channels/{channelId}            UpdateVideoChannel
DELETE /video_management/channels/{channelId}            DeleteChannel
PATCH  /video_management/channels/{channelId}/actions    channelActions
```

Capitalization of these operation IDs is mixed: `getChannelDetail` and `channelActions` begin in lowercase, while `UpdateVideoChannel` and `DeleteChannel` begin with capitals.